# Code review: parent IDs in nested beta calls

A pull request using the Anthropic Python SDK contains these beta calls, with `client` as the SDK client:

```python
stores = client.beta.memory_stores
stores.memories.retrieve(memory_store_id, memory_id)
stores.memory_versions.redact(memory_version_id, memory_store_id)
stores.memory_versions.list(memory_store_id)
client.beta.vaults.credentials.mcp_oauth_validate(vault_id, credential_id)
```

**`memories.retrieve` needs a fix.** The author ordered the arguments as they appear in `/v1/memory_stores/{memory_store_id}/memories/{memory_id}`, but the signature is `(memory_id, *, memory_store_id, **params)`. The bare `*` makes the store ID keyword-only. `update` (POST) and `delete` (DELETE) take the same arguments on the same path as this GET. Expect `BetaManagedAgentsMemory` from `retrieve` and `update`, and `BetaManagedAgentsDeletedMemory` from `delete`.

**`redact` needs a fix.** The order is right, but `redact(memory_version_id, *, memory_store_id)` does not accept the store ID positionally. It posts to `/v1/memory_stores/{memory_store_id}/memory_versions/{memory_version_id}/redact` and returns a `BetaManagedAgentsMemoryVersion`.

**`memory_versions.list` is correct.** Its signature is `list(memory_store_id, **params)`, a GET on `/v1/memory_stores/{memory_store_id}/memory_versions` that returns `SyncPageCursor[BetaManagedAgentsMemoryVersion]`. Fetching one version switches to the keyword form: `retrieve(memory_version_id, *, memory_store_id, **params)` sends GET to that path plus `/{memory_version_id}` and returns a `BetaManagedAgentsMemoryVersion`.

**`mcp_oauth_validate` needs a fix.** The credential ID leads and the vault ID follows by keyword, as in `mcp_oauth_validate(credential_id, *, vault_id)`. The request is POST `/v1/vaults/{vault_id}/credentials/{credential_id}/mcp_oauth_validate`, and the result type is `BetaManagedAgentsCredentialValidation`.

Corrected version:

```python
stores = client.beta.memory_stores
stores.memories.retrieve(memory_id, memory_store_id=memory_store_id)
stores.memory_versions.redact(memory_version_id, memory_store_id=memory_store_id)
stores.memory_versions.list(memory_store_id)
client.beta.vaults.credentials.mcp_oauth_validate(credential_id, vault_id=vault_id)
```